**Claude's `str_replace` edit matched nothing, and my agent carried on as if it had worked**

*My text editor handler catches the exception and sends back an ordinary result. How do I signal a failure through the Claude API?*

Flag the result as an error. The bash tool and the text editor tool both run in your code, and both report a failure in the same shape: a `tool_result` block whose `tool_use_id` matches the failed `tool_use` request, with the error text in `content` and `"is_error": true`.

```json
{"type": "tool_result", "tool_use_id": "...", "content": "old_str not found in src/app.py", "is_error": true}
```

That block is what lets Claude recover from the failed call. Use it for a shell command that your handler rejected as well as for a file edit that could not be applied.